On Claude Models on Google Cloud (Anthropic managed), the Files API works with the Messages API and with Managed Agents. The Files API lets a developer upload content a single time and identify it afterward by a unique `file_id`. For this Anthropic managed offering on Google Cloud, the status of both APIs is Available, and the model coverage of each is all models.